**Ten tools for querying app monitoring data**

Querying an app's monitoring data through Expo Observe is spread over ten tools. Three have error in the name: `observe_errors`, `observe_error_breakdown` and `observe_error_occurrences`. Two name events, `observe_events` and `observe_event_names`, and two name metrics, `observe_metrics` and `observe_metrics_summary`. The remaining three are `observe_routes`, `observe_session` and `observe_span_names`. The whole set ships with the Expo connector listed on the Claude marketplace.